**What is the model allowed to do freely at Block?**

According to Bradley Axen, Block's Head of AI Capabilities, speaking to Anthropic in October 2026, Block intentionally lets the model open pull requests, review code, and query Block's logging systems and analytical databases. The purpose is to help people move faster. Axen described these as part of a whole class of day-to-day actions you want to enable to make people productive, where blocking isn't worth it. This sits alongside a stricter rule: merges to main and production deploys at Block are always left to people.